**I'm new to the Claude Agent SDK. What options do I pass in Python so my agent can run a Claude Code dynamic workflow?**

Include `"Workflow"` in the tool allowlist. That tool runs the orchestration script Claude writes to coordinate subagents. The Claude Cookbook dynamic workflows example, published July 22, 2026, uses this configuration, where `WORKSPACE` is the folder holding your files and `MODEL` is your chosen model:

```python
options = ClaudeAgentOptions(
    cwd=str(WORKSPACE),
    model=MODEL,
    allowed_tools=["Read", "Write", "Edit", "Glob", "Grep", "Workflow"],
    permission_mode="acceptEdits",
    max_turns=40,
    setting_sources=[],
)
```

The explicit list matters because the SDK shows no interactive permission prompts, so tool calls follow the rules you configure. Subagents spawned by the workflow run in `acceptEdits` mode and inherit this allowlist. A read-only call such as Bash may still succeed outside the list, since non-interactive runs auto-allow read-only commands and deny the rest.